A `docker-compose.yml` file in a repository is a detection pattern for the claude-code-setup plugin's claude-automation-recommender skill. The skill's reference associates a Compose file with orchestrating containers, a Dockerfile with building images, and container debugging with reading logs and using exec. Any of these points the skill to Docker MCP, the MCP (Model Context Protocol) server it lists under Containers & DevOps as best for "Container management".